**Q: Is there any configuration of Claude Managed Agents that's eligible for ZDR?**

Only one: self-hosted Managed Agents under Legacy ZDR. Outside that exception, Claude Managed Agents (beta) is not eligible for zero data retention (ZDR). Both parts of the exception have to hold: the sandboxes are self-hosted, meaning they run on your own infrastructure, and the arrangement is Legacy ZDR. Cloud sandboxes, the environments created with `type: cloud`, fall outside it and are not eligible. Managed Agents sessions are also stateful resources whose transcripts persist until you delete them. The ZDR exception doesn't carry over to HIPAA, for which no Managed Agents sub-feature is eligible.